**How can I slip an extra instruction to Claude after each tool result with the Python tool runner?**

Call `runner.append_messages()` inside the loop. In the Claude Python SDK's beta tool runner, that call signals that you're managing history, so the automatic append is skipped for the iteration. Include the assistant message and tool result ahead of your instruction. Here `runner` comes from `client.beta.messages.tool_runner(...)`:

```python
for message in runner:
    if message.stop_reason != "tool_use":
        continue

    tool_response = runner.generate_tool_call_response()
    if tool_response is not None:
        runner.append_messages(
            message,
            tool_response,
            {"role": "user", "content": "Please be concise."},
        )
```

The `continue` avoids running calls from turns with other stop reasons, and leaving state alone when there's no tool call lets the loop exit.